Before letting her media buyers connect Claude to their tracking accounts, agency owner Priyanka asks two questions: whose login does Claude use, and is it working on real data or a copy?

The Voluum plugin's Claude marketplace listing answers both in one sentence: it "Uses your own Voluum OAuth login and acts on your behalf against the live Voluum API." Voluum is the performance-marketing tracking and analytics platform her team uses. Each person who connects the plugin signs in with their own Voluum OAuth login, and the plugin acts on that person's behalf. Its calls go to the live Voluum API. This matters because the plugin lists tools that change things, such as `create_campaign`, `archive_campaigns` and `bulk_update_offers_csv`, so Priyanka's buyers should treat a request to create, archive or update as an action against the live API.